The bookkeeper at a small real-estate agency asks the developer of its listing-writing tool three things: what determines the charge, what currency it comes in, and how it can be paid. The developer has been logging requests in a spreadsheet to guess at the first answer. Claude API billing is based on actual monthly usage, so the charge follows what the tool consumed that month. All payments are in USD, and both credit card and invoicing options are available. Major credit cards are accepted for standard accounts, and enterprise customers can arrange invoicing.

For checking consumption, usage tracking is available in the Claude Console at https://platform.claude.com/. Payment methods are managed on the Console's Billing page, `platform.claude.com/spending/billing`.